**My agent behaves nicely in the Claude Console now. How do I get my app to use that same agent?**

Carry two identifiers over. In Console, copy the agent ID and the environment ID, then reference both in your code when you create sessions with Claude Managed Agents (beta). With the Python SDK, where `client` is your API client, it looks like this:

```python
session = client.beta.sessions.create(
    agent="agent_01J8XkN5uT3vHpLqRfWdY2",
    environment_id="env_01K2mPsT7hNwR4jXuLvCqD8",
    title="My first session",
)
```

The IDs shown here are examples, so substitute the values that Console gives you. The call points at the agent you configured visually by its ID, and it doesn't repeat the model, system prompt, tools or skills. Make this move once the agent works as expected in your Console testing.